`web_search_20250305` can still be declared in Claude API requests, although it is the previous version of the web search tool. What it lacks is dynamic filtering, in which Claude writes and executes code to filter results before they reach the context window. Support for that feature comes with `web_search_20260209` and later versions such as `web_search_20260318`, on Claude 4.6 and later models (Fable and Mythos included).

```json
{ "type": "web_search_20250305", "name": "web_search" }
```